**A leftover dependency after the aiohttp transport moved into the SDK**

While cleaning up a manifest during a move to version 1.x of the Claude API's Python SDK, look for a package that was added purely to get aiohttp support. The `anthropic` 1.x package bundles its own aiohttp transport, and installing `anthropic[aiohttp]` brings in only `aiohttp`. The leftover is `httpx-aiohttp`. It is safe to remove on one condition: the project pinned it solely so that `DefaultAioHttpClient()`, the SDK's aiohttp client, would function.